The MCP connector on Claude Platform connects Claude to remote MCP servers so that it can call their tools, and you do not run your own MCP client. Client-side MCP helpers cover the opposite setup. They are SDK helpers that convert between MCP types and Claude API types when you do run an MCP client, for example for local servers, prompts or resources.